**Troubleshooting: Always allow isn't available for a Microsoft 365 connector tool**

*Symptom.* A member can't choose Always allow, the setting that lets Claude use a tool without asking first.

*Check the plan and the tool.* On Team and Enterprise plans a limit covers 11 tools: `outlook_send_mail`, `outlook_forward_mail`, `outlook_send_draft`, `outlook_create_event`, `outlook_update_event`, `outlook_delete_event`, `outlook_respond_to_event`, `outlook_set_vacation`, `teams_send_chat_message`, `teams_send_channel_message` and `teams_reply_channel_message`. Users on Free, Pro, Max and Ultra plans can choose Always allow for them.

*Check the install date.* An organization that first added the connector after November 9, 2026 is exempt, and its admins can set each tool to Always allow, Always ask (previously Needs approval) or Blocked. Reinstalling is a poor fix: removing and re-adding the connector usually keeps the original install date.

*Check what the admin saved, and when.* In other organizations, an admin who sees a notice about these tools can set one to Always allow in Review write tools, in Review tool restrictions or on the Tools tab. The limit ends right away for that tool. A setting saved before November 9, 2026 doesn't count until an admin saves it again, and an organization with several Microsoft 365 connectors must save the tool on each one.

*Check HIPAA.* Where an organization has enabled HIPAA, neither an admin's Always allow nor a first-time install ends the limit.

*Check Cowork.* There, users can choose Always allow only when the organization setting Allow "Always allow" for connector tools is on.

*After the fix.* A member's earlier Always allow choice can take effect right away, so Claude can stop asking that person. Claude asks everyone else by default until they choose it.